A study-guide service asks Claude hundreds of questions about the same novel in a bulk job, repeating the full text in every request. The developer marked the novel for reuse and budgeted as though every request after the first would reuse it, but only some did.

Prompt caching, which reuses shared prompt content marked with `cache_control`, does work with the Message Batches API. Cache hits there are best-effort, because batch requests run asynchronously, possibly at the same time and in any order. Typical hit rates range from 30 percent to 98 percent, depending on traffic patterns.

To improve the odds, the developer puts an identical block in every request and keeps requests flowing steadily so entries don't expire after their 5-minute lifetime:

```python
{
    "type": "text",
    "text": "<the entire contents of Pride and Prejudice>",
    "cache_control": {"type": "ephemeral"},
}
```